**Code review: a managed allowlist for Claude Code plugin marketplaces**

The change below restricts which plugin marketplaces (catalogs of plugins) Claude Code accepts. The fleet runs several client versions, and some developers add the team marketplace with `ref: "main"`.

```json
{
  "allowedMarketplaces": [
    { "source": "github", "repo": "your-org/tools-*" },
    { "source": "hostPattern", "hostPattern": "github\\.example\\.com" }
  ]
}
```

**Key name.** `allowedMarketplaces` is an alias of `strictKnownMarketplaces`, as `additionalMarketplaces` is of `extraKnownMarketplaces`. Clients before v2.1.232 ignore the aliases, so a mixed fleet should keep the canonical name. If a file carries both spellings, the canonical key's value is the one that applies.

**Wildcard.** `your-org/tools-*` is invalid and matches nothing, since the `*` must stand for the whole repository name; `*/plugins` fails the same way. Write `your-org/*`, which covers every repository of that owner on v2.1.223 or later. Check the capitalization, because allowlist wildcards are case-sensitive. Any `path` is accepted unless the entry pins one.

**Ref.** For `github` and `git` entries, `ref` must match or be absent on both sides, and wildcards follow that rule. An entry with no `ref` misses the `ref: "main"` sources, so they need their own entry.

**Host pattern.** This regular expression suits a GitHub Enterprise Server host, but it matches anywhere in the hostname until it is anchored with `^` and `$`. It is compared with the host of `github`, `git`, and `url` sources, and `github` sources always count as `github.com`.

```json
{
  "strictKnownMarketplaces": [
    { "source": "github", "repo": "your-org/*" },
    { "source": "github", "repo": "your-org/*", "ref": "main" },
    { "source": "hostPattern", "hostPattern": "^github\\.example\\.com$" }
  ]
}
```